**Cached tokens are always 90% off, right?**

*Our cost spreadsheet bills every Claude prompt cache hit at a tenth of normal input. Does that hold for any model we pick?*

It doesn't. The price of a cache read (tokens served from a previously cached prompt prefix) depends on the model. The standard multiplier is 0.1 times the base input price, with two groups of exceptions:

- **0.05x:** Claude Opus 5.6, Claude Opus 5.5, Claude Sonnet 5.6 and Claude Sonnet 5.5.
- **0.025x:** Claude Fable 5.2, Claude Mythos 5.2, Claude Fable 5.1 and Claude Mythos 5.1.

Claude Sonnet 5 and Claude Sonnet 5.6 show the gap. Both charge $2 per million base input tokens, yet cache reads cost $0.20 per million on Sonnet 5 and $0.10 on Sonnet 5.6. Your spreadsheet needs a per-model rate.